# Worked example: sizing connections and hooks for the self-hosted Agent Proxy

An operator runs the self-hosted Agent Proxy for Claude Code with a request hook, a hook that the proxy runs and shows request bodies to. She wants to know which limits apply.

**Connections.** The proxy never serves more than 1024 connections at once. `GOMEMLIMIT`, the memory limit of the proxy's runtime, has no default, but once it is set the proxy also serves at most one connection per 4 MiB of the limit. Her value is `2GiB`, which is 2048 MiB, and 2048 ÷ 4 gives 512 connections. At `4GiB` the calculation reaches 1024, and a larger limit doesn't go past that ceiling.

**Hook runs.** `SELF_HOSTED_AGENT_PROXY_HOOKS_DIR` gives the hooks folder as an absolute path and has no default. `SELF_HOSTED_AGENT_PROXY_HOOK_MAX_PROCESSES` caps simultaneous runs of the request hook at `64` unless changed, and accepts 1 to 1024. `SELF_HOSTED_AGENT_PROXY_HOOK_TIMEOUT_SEC` allows one run `30` seconds by default and accepts whole seconds from 1 to 240. She picks 128 runs and 10 seconds.

**Body size.** `SELF_HOSTED_AGENT_PROXY_HOOK_MAX_BODY_BYTES` is the most bytes of a request's body that the hook is shown, 64 MiB by default. It takes a whole number of bytes, so her 1 MiB is written `1048576`. The value `0` would show the hook every body whole.

```bash
GOMEMLIMIT=2GiB
SELF_HOSTED_AGENT_PROXY_HOOKS_DIR=/etc/agent-proxy/hooks
SELF_HOSTED_AGENT_PROXY_HOOK_MAX_PROCESSES=128
SELF_HOSTED_AGENT_PROXY_HOOK_TIMEOUT_SEC=10
SELF_HOSTED_AGENT_PROXY_HOOK_MAX_BODY_BYTES=1048576
```

The proxy reads these environment variables at startup.